Out of habit from writing HTTP request code, Amara typed her header as a key and value pair, like `{"X-API-Key": "..."}`, while preparing to list her company's remote Model Context Protocol (MCP) server. She is unsure whether the listing file wants that shape.

The MCP Registry (currently in preview) uses a different shape in `server.json`. Within a `remotes` entry, which describes one remote endpoint, the `headers` property is an array, and each item in it is a header object. A header object for an API key looks like this:

```json
"headers": [
  {
    "name": "X-API-Key",
    "description": "API key for authentication",
    "isRequired": true,
    "isSecret": true
  }
]
```

This object has four fields: `name`, `description`, `isRequired` and `isSecret`. Amara therefore writes the header's name as the value of `name`, and she keeps the square brackets even when she lists a single header.